In a browser-based video editor, a side panel previews each edit as Claude composes it: clip name first, then start time, then duration. After the developer began requesting the final summary in a fixed JSON shape, the panel went from filling in gradually to appearing in one jump.

Both behaviors are normal when streaming strict tool calls from the Claude API. With `strict: true` on a tool definition, here on `claude-opus-5-6`, the tool's input can be delivered one parameter at a time or all at once when the call ends. Requests with a JSON output format are one case where the whole call arrives at the end, and requests that Inference hooks govern are another.

The panel has to handle both. It should accumulate whatever input arrives and render correctly whether that happens in several steps or in one. Executing the edit waits for `message_stop` with stop reason `tool_use`.